Judging context-management strategies against each other calls for the total context per turn. With the Anthropic Python SDK, `usage.input_tokens` alone excludes cached tokens, so cache hits would look like dips; the sum avoids that:

```python
u = response.usage
total_in = (
    u.input_tokens
    + (getattr(u, "cache_read_input_tokens", None) or 0)
    + (getattr(u, "cache_creation_input_tokens", None) or 0)
)
```

Charting this total, marking turns with clearing or compaction, and drawing the configured trigger thresholds is the job of `plot_trajectories` in the Claude Cookbook's March 20, 2026 context engineering notebook. Final context size and file-read counts across sessions are compared by `plot_summary_bars`.